How much Git activity can run in parallel on one self-hosted Claude Managed Agents server? Unless the operator changes it, the server carries at most 32 Git requests at once. The figure can be set to a different number, provided that it is at least `1`. The setting that holds it is `git.max_concurrent_transfers`, and its environment variable is `CMA_GIT__MAX_CONCURRENT_TRANSFERS`.